**Choosing the base branch for a Python SDK pull request**

Anyone opening a pull request for the Anthropic SDK for Python has to pick a branch to target. One branch is excluded outright by CLAUDE.md, the guide for human and AI contributors in anthropics/anthropic-sdk-python: a pull request never goes to `next`. The correct choice is whichever branch is the default. For the public repository, that branch is named `main`.